A computer science student copied a video playback command from a teammate and would like to understand each option before changing it. Their project captures raw frames with the Zoom Meeting SDK for Windows, and the command reads:

```cmd
ffplay -video_size 1280x720 -pixel_format yuv420p -f rawvideo output.yuv
```

The zoom-meeting-sdk-windows skill, found in the partner-built Zoom plugin in Anthropic's knowledge-work-plugins repository, explains the three video flags, which appear in both its ffplay and ffmpeg commands. `-video_size WxH` sets the frame dimensions, for example 1280x720. `-pixel_format yuv420p` selects the I420/YUV420 planar format. `-f rawvideo` declares that the input is raw video with no container. The student has to supply these details because a raw YUV file has no header to describe its own format.